A GitHub organization can be missing from the list offered while an Owner connects GitHub for Claude Code analytics at claude.ai/admin-settings/claude-code. The fix is to ask one of the owners of that GitHub organization to link it to the Claude organization. This situation arises in the authentication step of enabling contribution metrics, which are in public beta for Claude for Teams and Claude for Enterprise.